**I've done plenty of code reviews, and I normally trust the project's README for intent. Any reason to treat a Claude API eval differently?**

For a health audit, yes. Every check is answered by looking at the eval's actual code, config and data, and the README is not the evidence to rely on. Suppose the README says the categories are balanced: load the cases and count the labels. Suppose it describes how scoring works: read the grader code to see what it accepts. The same rule holds across task design, harness design, metrics hygiene, grader design, and the check on whether the eval can detect the change you're after.